**Is `xhigh` the right effort setting for every Opus model?**

*Someone told me to put `xhigh` everywhere. We're deciding between Claude Opus 4.8 and Claude Opus 5, and I'd like the migration tool's view.*

The recommendation depends on the target model. As part of a migration, `/claude-api migrate` (a subcommand of the `claude-api` skill) does effort calibration: it suggests a starting value for `output_config.effort` suited to the model you're moving to. On Claude Opus 5, its example starting point is the default, `high`. On Claude Opus 4.8 and Claude Opus 4.7, it's `xhigh` for coding and agentic use cases, so that advice is tied to both the model and the workload.